**Voice mode: plans, platforms and usage limits**

Voice mode, Claude's feature for spoken conversations, is offered on every plan: Free, Pro, Max, Ultra, Team, and Enterprise. It runs on Claude Mobile (iOS and Android), on Claude Desktop, and on the web, although it is built to work best from a phone. Talking with Claude from an Apple Watch is possible as well. Voice conversations count toward the regular usage limits set by the user's subscription plan.